**Cyber Verification Program Security Requirements: scope**

The Cyber Verification Program (CVP) Security Requirements are the security obligations that Anthropic places on customers in the program. A customer must meet them and keep meeting them for each access level it holds. The program calls each of these an "Access Level", and Defense Access and Red Team Access are two examples. The requirements apply both to Approved Users, the people approved to use the access, and to Granted Workspaces, the workspaces that receive the grant.